Every morning Tomás, a mobile developer, pastes his team's coding conventions as his first message to Claude Code, believing that each session starts blank.

A Claude Code session loads content into its context window, the store of everything Claude knows about the session, before he types anything. That startup content is the system prompt, environment info, CLAUDE.md files, auto memory (`MEMORY.md`), MCP tool names and skill descriptions. If Tomás moves the conventions into the project's CLAUDE.md, they are present from the start and he can stop pasting them.

AGENTS.md files can load in place of CLAUDE.md. His own setup may add more at startup, such as an output style or text passed with `--append-system-prompt`. All of this takes space: in an illustrative example session, the project CLAUDE.md used 1,800 tokens, though real sizes vary.